**Q: I have a backlog of unrelated jobs: add logging, support .pptx files, look into a failing test. Do I have to feed them to Claude Code one after another?**

No. You can start several instances of Claude Code at once and give each one a different task, so one adds logging while another works on `.pptx` support and a third investigates the failing test. Claude is lightweight, which makes extra copies easy to spin up. The result works like a team of virtual software engineers developing different parts of your project simultaneously instead of sequentially.

One caution applies: instances don't know what the others are doing and may edit the same files, so give each one its own workspace, such as a Git worktree (a full project copy in its own directory).